Some Claude API keys are not tied to a single workspace, and Rust code using such a key names the workspace itself. The beta `anthropic` SDK lets each request carry it on the params:

```rust
let params = params.workspace_id("wrkspc_...");
```

A client-wide setting also exists, `anthropic::ClientBuilder::from_env().default_header("anthropic-workspace-id", id).build()?`, with one exception to remember: Admin API calls reject the `anthropic-workspace-id` header.